**Stopping the intervention compared with leaving the study**

Anthropic's clinical-trial-protocol skill (GitHub repository anthropics/healthcare) has Claude generate protocol Section 7, Study Intervention Discontinuation and Participant Discontinuation/Withdrawal, in three subsections with an 80-line target. The first two describe different outcomes. Under 7.1 the participant stops receiving the intervention and stays in follow-up. Under 7.2 the participant withdraws completely and takes no further part.

| Trigger | 7.1 Discontinuing the intervention (ten criteria) | 7.2 Withdrawal from the study (five criteria) |
|---|---|---|
| Participant | Withdraws consent for the intervention but agrees to follow-up | Withdraws consent for all study procedures |
| Investigator | Identifies a safety concern | Identifies a safety concern requiring immediate study discontinuation |
| Sponsor | Terminates the study or deems the intervention unsafe | Terminates the entire study |
| Death | Listed | Listed |
| Other criteria | Disease progression per protocol-defined criteria, unacceptable toxicity, intercurrent illness preventing safe continuation, major protocol deviation, pregnancy, persistent non-compliance | Lost to follow-up despite documented contact attempts |

Consent follows the same split. Partial withdrawal means leaving the intervention while continuing follow-up visits, and complete withdrawal ends data collection. The protocol should clarify, in line with the informed consent, whether data gathered earlier may still be used.

Death appears in both lists. The skill specifies that its date and cause are documented, from a death certificate or medical records if possible, and that all deaths are reported as serious adverse events (SAEs).